# Shown and withheld: reading Anthropic telemetry destinations in Terraform

Telemetry destinations are registered OTLP/HTTP endpoints that receive traces from the API. The `anthropic_beta_telemetry_destinations` data source, part of the Anthropic Terraform provider in public beta, returns some details about them in full and never returns others.

| Subject | Shown | Not shown |
|---|---|---|
| Endpoint | `endpoint_url`, the base URL exactly as registered | The per-signal path, such as `/v1/traces`, which the API appends on delivery unless `traces.endpoint_url` is set |
| Request headers | Their names, in `header_names` | Their values, which are write-only |
| Latest failure | A message in `delivery_health.traces.last_error` | The endpoint's response body, header values, network addresses and TLS details |

Header values cannot be read back, yet setting one leaves a trace. `updated_at`, the time of the last change to a destination's configuration or state, always moves when an update sets a header value, even an identical one. It also moves when an update changes the destination's workspace list. It does not move when a single workspace is added to or removed from that list, or when `delivery_health` changes.

The failure messages are short. A certificate or handshake detail never appears beside `TLS failure`, and no address appears beside `invalid address`. That second message is used for a hostname that doesn't exist and equally for an address that isn't publicly routable. Other examples are `timeout`, `connection failure`, `temporary DNS failure`, `redirect (status 301)` and `HTTP error (status 503)`. For the likely cause behind each, the reference is the OpenTelemetry export guide.